**`thread.fork()` and thinking blocks**

`thread.fork()` (the Python form) copies an SDK message thread helper, and the copy retains the conversation's thinking blocks. That matters when the goal is a different `system` or `tools` on a model with preserved thinking. In that case, skip the fork. Take the helper's params, which contain its fields and full conversation, omit the thinking blocks, and create a new thread from the result. Message threads are a Claude API beta, enabled by the header `message-threads-2026-08-12`, that keeps a conversation on the server briefly.